`model_id_prefix` matters when a self-hosted Claude Managed Agents server on the `bedrock` inference provider looks for a newer model. If the model has no inference profile whose ID starts with your `model_id_prefix`, Amazon Bedrock is listing it under another ID, and saving an agent can fail with `model is not supported`. Map the model ID to fix this, and restart your servers after changing the setting.